For a broken-link auditor on `claude-sonnet-5-6`, a developer wants Claude to know three things after each page load: where the browser ended up, the page's title, and the HTTP status. She planned to assemble that sentence by hand.

The SDK browser toolset class (beta, Python and TypeScript) formats it for her. A driver's `navigate` member, the action that loads a page, returns a `BetaBrowserNavigateResult`, and Claude reads it in this form:

```
Navigated to {url} — {title} (HTTP {status})
```

The URL deserves a look before she returns it. The SDK doesn't parse it, so whatever her driver wrote goes to Claude: a username or password embedded in the URL, the path of a `file:` URL, or the contents of a `data:` URL. The SDK only trims the ends, replaces control characters with spaces, and cuts the URL at 4,096 characters.